Fallback credit, the Claude Platform beta (header `fallback-credit-2026-07-01`) that avoids paying twice to cache a conversation when a refused request is retried on another model, supports ten models:

- `claude-fable-5-2`
- `claude-mythos-5-2`
- `claude-fable-5-1`
- `claude-mythos-5-1`
- `claude-fable-5`
- `claude-opus-5-6`
- `claude-opus-5-5`
- `claude-opus-5`
- `claude-sonnet-5-6`
- `claude-sonnet-5-5`

The list has three Fable models, three Opus models, two Mythos models and two Sonnet models.